**Finding broken or ignored configuration in Claude Code**

A hook matcher that never matches, a permission setting that is being ignored, a sandbox that is unavailable, an error in the keybindings, or a broken agent, skill, command or output style file: since release 2.1.327, Claude Code lists all of these in one place, the `/status` command. A related question is whether a settings row is being overridden by other settings. For that case, 2.1.327 added a note to `/config`.

```
/status
```